**Anatomy of a Get Per-User Cost response (Claude Enterprise, legacy)**

`GET /v1/organizations/analytics/user_cost_report` is a legacy Claude Enterprise report that ranks users by spend in USD. It requires an API key with the `read:analytics` scope. New integrations should use `GET /v1/organizations/analytics/cost` in the Usage and Cost Analytics API.

The JSON body has five top-level fields. `data` holds the cost rows, `data_refreshed_at` describes the freshness of the data, `has_more` and `next_page` drive pagination, and `organization_id` identifies the organization.

Within a row, the time fields depend on the `bucket_width` query parameter. When it is set, a row's `starting_at` is an RFC 3339 timestamp that marks the inclusive start of that row's UTC time bucket. When it is omitted, the row's `starting_at` is null, and the row covers the entire requested range after the request's `starting_at` and `ending_at` have each been rounded down to the hour.

Money arrives as text. Both `amount` and `list_amount` are decimal strings in fractional cents, so `"amount": "41280.000000"` with `"currency": "USD"` means $412.80. `amount` is the figure after discounts and before credits, while `list_amount`, for example `"51600.000000"`, is the list price before any discount.

The `token_type` field has a value only on rows whose cost component, `cost_type`, is `tokens`, and it is null on every other row. Its five values are:

- `uncached_input_tokens`
- `cache_read_input_tokens`
- `cache_creation.ephemeral_5m_input_tokens`
- `cache_creation.ephemeral_1h_input_tokens`
- `output_tokens`